**Who on our side is supposed to create the Gong API key for Claude Tag? Can any rep generate one, or should I just use my own admin login?**

A Gong technical admin has to generate it; the output is an access key plus an access key secret, which you then enter in the Claude Tag connect form. Gong ties the key to the admin account that created it. For that reason, have a dedicated admin account create the key where possible instead of a person's regular admin login. Gong publishes its own walkthrough for creating the credential at help.gong.io/docs/receive-access-to-the-api.